A warehouse inventory chatbot occasionally gives odd answers, and its maintainer wants a record of each request the app sends to the Claude API. After searching `AnthropicClient` for a verbosity or debug switch and finding none, the maintainer starts adding print statements around every call.

The search came up empty because the Anthropic C# SDK has no logging option. The way to log requests is middleware. Write the middleware with `Handler.Create()`, put the logging code inside it, and set it in `Handlers` when you create the client.

For the inventory chatbot, this places the logging logic in one middleware registered at the point where the `AnthropicClient` is constructed. The maintainer can then remove the print statements scattered through the call sites.